**What must stay empty in the realm, and the one tab that must not**

Much of the Keycloak setup for self-hosted Claude Managed Agents consists of leaving things out. The realm accepts workload authorization grants signed by the deployment and issues tokens for one MCP server. These places stay bare or nearly bare.

1. **A user's groups.** Every agent and subagent has a user of its own, because Keycloak doesn't check `agent_id`. The user joins no group. Its tie to the agent is a link to the deployment's provider on **Identity provider links**: the agent ID goes in **Username**, and the grant's `sub` goes in **User ID**.
2. **The inside of a scope's role.** Each MCP scope has one realm role, and that role contains no other role.
3. **Default roles and groups.** A scope's role appears in neither.
4. **A user's extra roles.** **Role mapping** lists only the roles for that agent's scopes. The `default-roles-` role, which Keycloak adds itself, is allowed to stay.
5. **The original client scopes of the deployment's client.** Only `basic` survives. Two entries, `roles` and `web-origins`, sit on the second page of the list and go too. **Full scope allowed** is switched off in the dedicated scope. The client scopes for the MCP server arrive later as optional entries.
6. **The path under the MCP server's URL.** The deployment's operator lists this one server's full URL for the realm, nothing else, and no other server sits beneath its path.

The **Scope** tab of an MCP client scope is the opposite case. It must hold the scope's role, since a client scope without a role is given to every agent.